Kwame owns his nonprofit's Claude Enterprise organization, which has never enabled Cowork. He wants staff to go from asking questions to getting finished files within a single conversation, and his checklist begins with "switch on everything Cowork-related first."

He can cross that line out. The feature he wants is the unified Claude experience, turned on with the Chat and Cowork unified setting in Organization settings > Capabilities by an Owner or Primary Owner. It has two prerequisites: Chat must be on, and Cloud code execution and file creation must be on. Cowork and Cowork in the cloud don't need to be on. The unified experience is not yet available for organizations using zero data retention for Claude Code, the HIPAA-ready configuration, or customer-managed encryption keys.